A consultant drafting a proposal for a property manager wants to promise a 2.3-second tenant assistant, quoting a published benchmark. The client's agent would query a slow legacy database and run on the Agent SDK.

That number, the p50 time to last token for Opus 5.5 at low effort with fast mode, prefetch and bigger pages, comes from the Claude Cookbook on latency optimization (November 2, 2026). Its workload was synthetic and its tools answered instantly, so real lookups add waits that the figures leave out. Testing focused on 5.5 models and the Messages API; output speed, thinking and settings like fast mode can change between model generations. The Agent SDK, Claude Code and other frameworks also have their own latency levers that the cookbook doesn't cover.

He should build an eval on the client's tasks and tools and quote those measurements.